**Our organization is restricted from adding to Claude Tag Bundles. I only want to tighten a domain entry, so shouldn't that count as removing access?**

It counts as adding. The Claude Tag API (beta, Claude Enterprise organizations only) classifies requests from restricted organizations like this:

* **Replacing repositories or plugins:** The outcome depends on whether the request adds anything or only removes.
* **Adding or updating a credential or domain entry:** This is always treated as a request that adds, even when it narrows or blocks access.
* **Deleting a credential or domain entry:** The restrictions don't prevent it, though an organization that uses a customer-managed encryption key (CMEK) can receive a `403`.

Your update therefore gets the same response as any adding request.